Every night, when a colleague's batch scripts run, a platform engineer's chat bridge fills its logs with 404 errors for sessions he never started. He wonders why they reach him at all.

An Anthropic workspace webhook fires for every `session.status_idled` event in the workspace, including sessions from other agents, scripts or teammates. The Slack × Claude Managed Agents quickstart (`managed-agents/slack` in Anthropic's claude-quickstarts repository) says the handler has to filter, and its rule is "Retrieve-then-filter, always first":

1. Call `sessions.retrieve(id)`.
2. Check the session's metadata for the `slack_channel` key, which the bridge sets on its own sessions.
3. Return 204 if the key is absent.

This happens before `events.list()` or any other work. Otherwise unrelated sessions throw 404 deeper in the handler.